**Security issue escalation in the MCP project**

The security issue escalation path in the Model Context Protocol (MCP) project goes first to a Core Maintainer and second to a Lead Maintainer, with an immediate response time. It is a maintainer-internal path that applies once a report exists, so it is not the way to report a vulnerability. A vulnerability is reported through a private advisory first.